Telling Claude Opus 5 in the system prompt that it must not think or reason is counterproductive when thinking is disabled. Such a rule makes it more likely that markup meant for internal use ends up in the text that the user reads, so the rule should be deleted. The markup in question is `<thinking>` tags or other internal XML tags, and their appearance in the visible response is referred to as tag leakage.